Priya leads a small release engineering team and has just cloned Anthropic's On-Call Kit (the anthropics/oncall-kit repository). She opens skills/triage/references/test-failures.md and sees incident numbers like INC-101 and counts like "seen 3×". She wonders whether these came from real outages and whether she should keep them.

They did not, and she should not. The file is a worked-example triage reference for CI test failures, meaning a playbook for diagnosing one class of problem. It states that everything in it is fictional example content to be replaced, and that covers the incident IDs and counts. Priya does not have to write the replacement from a blank page. The Mine phase of the kit's `oncall-setup` drafts real reference files from her team's own incident history, using the same structure that the example demonstrates.